Every week, the editors at Marisol's trade newsletter correct drafts produced by an AI agent. Their comments are thoughtful, but they stay in the margins, and someone has to remember to pass them along by hand. Marisol asks how her colleagues' decisions could reach the agent without that manual step.

The Code with Claude session on teaching agents to learn from your team addresses this. According to its page on claude.com, the session covers closing the feedback loop so that team judgment flows back automatically. In Marisol's case, closing the loop would mean the editors' judgment returns to the agent instead of stopping at the draft.

The same session describes an agent that improves itself daily by treating instructions as code, edited, reviewed and merged like any pull request (PR). A recording is offered on the session page.